Which runtime setups exist for our agents, and what is behind this one ID? An operations engineer at a furniture marketplace answers those questions from a hand-edited wiki page that has drifted out of date. She wants an admin screen in the company's Ruby app that asks the platform itself.

Claude Managed Agents calls these setups environments, and the Ruby SDK reads them through the `client.beta.environments` namespace. `list` needs no arguments, while `retrieve` takes an environment ID, a value beginning with `env_`.

```ruby
environments = client.beta.environments.list
env = client.beta.environments.retrieve(environment.id)
```

The overview table uses the first call and the detail view uses the second. Cleanup buttons can use the same namespace, since `archive` and `delete` also take the environment ID. `archive` makes an environment read-only and lets existing sessions continue. `delete` works only if no sessions reference the environment.